# Questions about tool text and length limits in the Claude Desktop on 3P export

These answers cover the OpenTelemetry export of Claude Desktop on third-party (3P), where `otlpContentCapture` lists the content categories sent to your collector. `toolDetails` captures tool input arguments, and `toolContent` captures tool output and requires traces (beta).

**How much tool output arrives?**
Up to 61,440 characters per item by default, in the Claude and Code tabs. Model responses and request and response bodies have the same cap.

**Are long prompts shortened too?**
No. The limit doesn't apply to user prompts.

**Can I tell when a body was shortened?**
Yes. Its body event has `body_truncated` with the value `"true"`, and the full character count is in `body_length`.

**Can the cap be changed?**
Set `otlpAttrMaxChars` to anything between 256 and 15,000,000 characters. Before raising it, check that your collector's request size limit and your backend can take the larger values.

**Does that key lengthen tool inputs?**
It doesn't. `tool_input`, an attribute in the `toolDetails` category, has smaller limits that the key leaves alone.

**I set `OTEL_LOG_ASSISTANT_RESPONSES` to `0`. Are tool inputs redacted?**
No. That variable (Claude Desktop 2.37337.1 or later) redacts model response text. With `toolDetails` listed, `tool_result` events still contain some or all of the input that Claude wrote. Claude's words can also appear in `user_prompt` events, as when Claude messages one Code session from another.

**Why does an agent's final response appear in `tool_result`?**
In **Auto mode**, the default for new Code sessions, agents deliver their final response as a tool input, in the foreground and in the background. Listing `toolDetails` therefore exports that response, whole or in part, with the variable at `0` as well.